**Request ID in the system prompt for tracing: harmless?**

*We put a fresh UUID at the top of every system prompt so we can match logs. It's a few characters, so Claude API prompt caching shouldn't care, right?*

It does care. Caching is a prefix match, and any byte change invalidates everything after it. A new UUID per call breaks the match silently. `Date.now()` in the system prompt has the same effect, as do keys ordered non-deterministically and a tool set that varies between requests.

To confirm it in TypeScript, repeat a request whose prefix should be identical and log the cache reads:

```typescript
console.log(response.usage.cache_read_input_tokens);
```

A value that stays at zero across the repeats means one of these silent invalidators is at work. Take the UUID out of the system prompt and check again.